Claude in Excel and Claude in PowerPoint are Claude's productivity suite integrations. Claude in Excel provides AI-powered formulas, data analysis and chart creation within Excel. Claude in PowerPoint generates and edits slide decks directly inside PowerPoint. Each one works in the application that it is named for, which matters to Claude Enterprise teams whose daily work happens in spreadsheets or presentations.